**What a permission-check hook can learn in Claude Code**

A hook that sees a permission check may need to know who triggered it and what the organization demands. Both became readable on October 5, 2026, in Claude Code 2.1.290. To distinguish a subagent from the main session, plugin hooks got `agentId` on the `tool.check` event. For the approval an organization requires for a given tool, a mod's hook got `ceiling`, present in both the question and the verdict it reads.